**Decision guide: Org reports or the Claude Academy enrollments endpoint?**

Claude Academy (academy.claude.com) is Anthropic's course site for learning to use Claude, and each member's record in a course is an enrollment. An organization can see this activity in two ways. The questions below pick between them.

*Do you just need to view the report?* Use **Org reports** in Claude Academy. It shows your organization's report and requires no code.

*Does another system need the data?* The Admin API's enrollments endpoint lists who took which course and who completed it. It fits three jobs:

- Showing finished Claude Academy courses in your learning management system
- Matching completions to the teams or departments in your own records
- Recognizing people who earn a course badge

*Is your organization eligible?* The endpoint serves Claude Enterprise organizations only. If HIPAA readiness is enabled for your organization, the endpoint isn't available to you.

*Which field answers your question?* This depends on the job. For a learning management system that tracks completion, test whether `status.type` equals `completed`. A badge is the wrong signal for that purpose: some courses never award one, and an awarded badge can later be deleted or revoked. For a recognition program that is specifically about badges, read `badge_issued_at`, which tells you whether and when the member received the course's badge. The C# and Go SDKs call this field `BadgeIssuedAt`, Java exposes it as `badgeIssuedAt()`, and PHP names it `badgeIssuedAt`.